A model-picker dropdown is being added to a newsletter-drafting tool, so writers can choose which Claude model produces their copy. The tool's help page has one sentence saying that drafts are not kept by Anthropic, and the developer wonders whether it stays true for every entry in the dropdown.

By default, Anthropic does not retain Claude API conversation content, meaning the prompts a customer sends and the outputs Claude returns. There is an exception tied to the model. The models that Anthropic designates as Covered Models require 30-day retention, unless the organization qualifies to use them with zero data retention.

Before shipping, the developer checks each model in the dropdown against Anthropic's Covered Models documentation. If one is a Covered Model and the organization does not qualify for zero data retention with it, the help text for that option has to state the 30-day retention.